A systems administrator has been asked to write up exactly what Claude could call if the company connected it to its customer success platform. He needs names, since a general description will not fill his inventory. The Gainsight (CS) listing in the Claude marketplace, which connects Claude to Gainsight CS, names 14 tools:

```
manage_cockpit_actions
manage_success_plan_actions
resolve_user
resolve_company
resolve_relationship
get_records
create_timeline_activity
fetch_timeline_activity_list
get_activity_types_config
get_object_metadata
get_picklist_values
fetch_cta_list
fetch_success_plan_list
run_query
```

Sorted by prefix, four begin with get, three with resolve, three with fetch, two with manage, one with create and one with run. The listing gives the tool names without individual descriptions or parameters, so he records all 14 as written, alongside the listing's tagline, "Query, write back and automate with real-time CS data."